**The search result has not come back yet**

Claude Opus 5.5 has requested a search tool, and the client is about to shorten the history before returning the output. It should wait. The turn that made the call has to be sent back with its thinking untouched for as long as its `tool_use` lacks a `tool_result`. Under preserved thinking in the Claude API, this unfinished exchange is the middle of a tool round, where compaction is never done.